**Decision guide: does the Tines plugin for Claude match the job?**

Three questions help compare a project with what the Claude marketplace listing for the Tines plugin describes.

**1. Is there something in Tines that outside clients should reach?**
The listing says that users can connect templates, send-to-story workflows and custom tools, then make them accessible to external MCP clients. A team that wants external MCP clients to reach any of those three kinds of items has the need that the listing addresses.

**2. Does the plan involve building a custom MCP server in Tines?**
Building is the plugin's stated purpose. Its description presents it as a way to build custom MCP servers securely, with Tines as the place where they are built. The MCP server is the piece that the user creates, while the external MCP clients are the parties that receive access.

**3. Do security and deployment speed matter to the choice?**
Both appear in the plugin's tagline, which reads "Securely deploy servers in a matter of seconds in Tines". That wording is the listing's own claim about how servers are deployed.

**Where to go next**
If the answers line up, the Tines plugin can be found in the Claude marketplace on claude.com. Its page, https://claude.com/marketplace/plugins/tines, includes an "Add to Claude" option that opens in a new tab.